**Q: Our developers keep adding their own MCP servers through Claude Code files, and some repos ship them too. Can we shut that off centrally in Claude Desktop?**

Yes. Claude Desktop v19.56994.1 (2026-12-22) added the managed configuration key `strictPluginOnlyCustomization`; the release notes for that version also covered 19.56994.0, which some computers got first. The key blocks MCP servers that come from users' and repositories' Claude Code files. Its type is `enum[]`, so the value is a list.

For MDM deployment through a plist or the registry, use the key name as written. Without MDM, in a local file or Bootstrap remote configuration, it sits under `workspace`:

```json
{
  "workspace": {
    "strictPluginOnlyCustomization": ["mcp"]
  }
}
```